**Choosing between `always_ask` and `auto` for my managed agent's tools. Is `auto` the "never interrupt me" option?**

It isn't. A permission policy governs whether a tool call in Claude Managed Agents (beta `managed-agents-2026-04-01`) waits for approval, and `auto` can still pause. When `auto` makes no determination about a call, the tool-use event arrives with `"evaluated_permission": "ask"`, exactly as it would under `always_ask`, and the call waits for your client.

So a toolset configured like this still needs approval handling:

```json
{
  "type": "agent_toolset_20260401",
  "default_config": { "permission_policy": { "type": "auto" } }
}
```

Answer each paused call with a `user.tool_confirmation` event whose `result` is `allow` or `deny`. Ask a person or apply your own rule, deny when the run is unattended, and never answer `allow` to every paused call.